A meal-delivery company builds separate container images of its Python support-ticket router for staging and production, because each has different Anthropic identity values hard-coded. The builds keep drifting apart.

For production workloads using Workload Identity Federation, which exchanges an identity provider's JWT for a short-lived Claude API token, the recommended pattern is a client constructed with no arguments:

```python
from anthropic import Anthropic

client = Anthropic()
```

The Anthropic SDK then finds credentials in environment variables or the active profile. The company ships one image everywhere and injects these per environment:

- `ANTHROPIC_FEDERATION_RULE_ID`
- `ANTHROPIC_ORGANIZATION_ID`
- `ANTHROPIC_SERVICE_ACCOUNT_ID`
- `ANTHROPIC_WORKSPACE_ID`
- `ANTHROPIC_IDENTITY_TOKEN_FILE`

The team should also confirm that `ANTHROPIC_API_KEY` is unset, since a leftover key ranks above these variables and silently overrides federation.